**Can the app's existing worker pool run Claude API callbacks in Java?**

Reusing a general worker pool for async Claude API callbacks creates a shutdown problem. The Anthropic Java SDK shuts down an `ExecutorService` it was given once the client is closed, so background jobs or a second client relying on that pool would lose it. Create a dedicated executor instead, and share it neither with other clients nor with other parts of the application. The builder method that receives it is `completionExecutor`, found in the latest SDK version.